**Troubleshooting: errors and duplicates on a Claude API message thread**

These entries apply to message threads, the beta Messages API feature enabled by the `message-threads-2026-08-12` header. A thread starts with a request carrying `"thread": {"type": "create"}`, and later requests carry `"thread": {"type": "continue", "previous_message_id": "<previous id>"}` with only new messages.

**A 400 error with code `thread_fingerprint_mismatch`.** A fixed field, one that must keep its create-time value, has changed. `model` and `thinking` are two examples. Read the error message, which names each field that differs. If the change was accidental, restore the original value. If it was deliberate, the existing thread cannot take it: send the full conversation in a fresh create request with the new values.

**A 400 error after adding a tool mid-thread.** Continue requests cannot contain `system` or `tools` in any form, including `null`. To alter the prompt or tool list, begin a new thread from the complete conversation.

**A 400 error saying "bound to a different conversation".** This can follow a new thread with a changed `system` or `tools` on a model with preserved thinking. The change invalidates the `thinking` and `redacted_thinking` blocks already in the conversation. Strip those blocks from the create request, and keep them out of any later replay, meaning any later resend of the whole conversation. The model will respond without that earlier reasoning.

**A message shows up twice.** The API does not compare the messages in a continue request with the ones it has stored. Something you resend may be duplicated in the conversation, or the request may fail.

**An error when the continue request opens with Claude's last reply.** This is a case of the same resending problem. The previous response is already stored in the thread, and a continue request that begins with it returns an error. Remove it and send only what came after.